A small architecture firm lets Claude read its project archive through a Claude Platform MCP tunnel (research preview). The firm skipped Workload Identity Federation and installed the Anthropic Helm chart with `setup.enabled: false`, supplying credentials by hand. Its administrator now wants a fresh connection credential.

Without programmatic access the chart makes no API calls, so rotating the tunnel token is manual. He clicks **Rotate token** on the tunnel detail page in the Claude Console, writes the new token into the `mcp-tunnel-token` Secret, and restarts the Deployment:

```bash
kubectl -n mcp-tunnel create secret generic mcp-tunnel-token \
  --from-literal=tunnel-token='eyJ...' --dry-run=client -o yaml | kubectl apply -f -
kubectl -n mcp-tunnel rollout restart deploy/mcp-tunnel
```

The click invalidates the old token immediately, so he runs both commands promptly afterwards.